**Before I use these trainer materials, who owns them and what license are they under? I assumed it was all Anthropic's alone.**

The copyright has two holders. AI Fluency for pK-12 Train the Trainer, the Claude Academy course that equips educators to run an AI fluency session for colleagues, is copyright 2026 Anthropic and the American Federation of Teachers. It is released under the CC BY-NC-SA 4.0 license, so that is the license whose terms to check before you use the course. The course also credits the AI Fluency Framework that it is based on, developed by Prof. Rick Dakan and Prof. Joseph Feller.